**`AnthropicClient.AsIChatClient` in the C# MCP client**

`AnthropicClient`, from the `Anthropic` package, is the starting point of the chat client in the C# example client for the Model Context Protocol (MCP). It receives the API key from configuration, and `.AsIChatClient("claude-haiku-5-5")` turns it into an `IChatClient`, the chat interface of Microsoft.Extensions.AI, for that model. `.AsBuilder()`, `.UseFunctionInvocation()` and `.Build()` complete the chain and enable automatic tool calls. Here `builder` is the application builder from `Host.CreateApplicationBuilder(args)`.

```csharp
using var anthropicClient = new AnthropicClient(new() { ApiKey = builder.Configuration["ANTHROPIC_API_KEY"] })
    .AsIChatClient("claude-haiku-5-5")
    .AsBuilder()
    .UseFunctionInvocation()
    .Build();
```